`claude_science_auto_review_enabled` and `claude_science_saved_work_import_enabled` are Claude Science settings update types in the Claude Compliance API feed, `GET /v1/compliance/activities`. Both occur in the `updates` array of a `ClaudeOrganizationSettingsUpdated` activity. The first records a change to the organization setting that lets members turn on Claude Science auto-review. The second records a change to the setting that lets members add Claude Science app work saved on their computer to Claude.